Specific BPM ranges may create supportive environments for neurodiverse individuals, a possibility that new research initiatives set out to explore. The idea arose when Claude linked two sets of remarks: comments on neurodiverse communities gravitating toward electronic music, and discussions about sound system experiences. This therapeutic dimension of electronic music was previously unexplored, according to David Boyle, whose company Audience Strategies used Claude on its "State of Electronic Music" report.